**My filtered Claude cost query finds nothing, even though we clearly spent money that week. What should I check first?**

Two mistakes make a filter in the beta Usage and Cost Analytics API match nothing. Check the spelling in `models[]` first, because a misspelled model name matches nothing and returns no error.

Next, confirm that the dimension applies to your organization type. For example, `api_key_id` applies only to Claude Console organizations, and `slack_channel_id` applies only to Claude Enterprise organizations. An inapplicable dimension is `null` on every row, and its filter matches nothing.

A few dimensions return an error instead when they aren't available to you: `rbac_group_id`, `organization_id`, `claude_project_id`, project tags, and chat and session tags.